Elements of `MCPServers` have the type `anthropic.BetaManagedAgentsURLMCPServerParams`. The slice is part of `anthropic.BetaAgentNewParams`, which a Go program passes to the beta call that creates a Claude Managed Agents agent. Every element stands for one MCP server and identifies it with a `Name` and a `URL`. Authentication is deliberately absent from the declaration, because credentials go in a vault, a credential store that a session attaches.

```go
servers := []anthropic.BetaManagedAgentsURLMCPServerParams{{
    Name: "github",
    URL:  "https://api.githubcopilot.com/mcp/",
}}
// use as MCPServers: servers in anthropic.BetaAgentNewParams
```